**Can I keep a new deployment's schedule switched off while I try it out by hand a few times? And will those trials be distinguishable from real scheduled runs later?**

Yes to both. Scheduled deployments in Claude Managed Agents (beta) accept manual runs even while paused, so you can pause first and then trigger test runs yourself. With the Python SDK:

```python
client.beta.deployments.pause(deployment.id)
run = client.beta.deployments.run(deployment.id)
```

The `run` call creates a session immediately, outside the cron schedule. It also writes a deployment run, the record kept for each attempt, with `trigger_context.type: "manual"`. Runs fired by the schedule carry `"schedule"` in that field, so the two kinds are easy to separate. Manual runs are how you test a deployment before committing to its schedule; unpause it once you are satisfied.